Priya runs support for a small scheduling app, and her inbox holds four different problems: an overcharged customer, a feature she knows won't be built, a service that is down, and a customer who stopped replying. She wants a sound starting point for each instead of a blank page.

The `/draft-response` skill covers all four. It belongs to the customer-support plugin in Anthropic's knowledge-work-plugins GitHub repository, and it includes response templates for acknowledging a billing or account issue, responding to a feature request that won't be built, communicating an outage or incident, and following up after a customer's silence.

She installs the plugin and describes the situation after the command:

```
claude plugin marketplace add anthropics/knowledge-work-plugins
claude plugin install customer-support@knowledge-work-plugins
```

```
/draft-response Customer hit a billing error and wants a resolution ASAP
```